An instructor who teaches medical coding at a community college is preparing practice exercises. Some begin with a written condition or operation and ask for the code, while others begin with a code that students must check or place in its group. He wants to know which kinds of lookup Claude could run for him.

The ICD-10 Codes Connector, from the ICD-10 Codes plugin in the Claude marketplace, provides nine tools over ICD-10-CM (diagnosis) and ICD-10-PCS (procedure) codes. Four are searches, split by code set and by starting point: `search_diagnosis_by_code`, `search_diagnosis_by_description`, `search_procedure_by_code` and `search_procedure_by_description`. Another three start with "get": `get_hierarchy`, `get_by_category` and `get_by_body_system`. The last two are `lookup_code` and `validate_code`. Going by the names, the description searches fit his wording-first exercises, and `validate_code` fits the checking ones.